**Worked example: drafting a reply to a six-building inquiry**

Suppose a prospect named Dana asks whether a business can service six buildings. The speed-to-lead skill in Anthropic's Small Business plugin, which drafts fast replies to inbound leads, gives Claude four rules for such a draft in its gotchas file.

**Answer the question.** A line like "Thanks for reaching out, we'll be in touch shortly" tells Dana only what she already assumed, and it wastes the one moment when a real answer would have won the job. The file's model reply is:

```
Hi Dana,
Yes — we cover multi-building portfolios on one service plan, and six is well
inside what we handle.
I could walk the sites Thursday morning or Friday after 1. Either work?
```

**Verify the times.** Thursday and Friday must come from the live calendar, with working hours and travel time between jobs respected. Without a connected calendar, Claude should ask for Dana's availability. A slot that turns out to be booked costs a second exchange and an apology.

**Give direction on price.** "USD 1,400 a month" under the owner's name is a commitment the prospect will hold them to, and the real figure depends on things the model cannot see: access, unit age, what the crew finds. The preferred wording:

```
Straight answer on pricing: it depends on unit age and access, but for a
portfolio that size it usually lands cheaper than per-building contracts.
```

Any draft that names a price is flagged in the owner's digest, the review summary, before approval.

**Skip invented familiarity.** Claude should reference only what the prospect wrote. Claiming to have followed their company is the same tell as a template, and an instant reply makes it obvious that nobody could have looked.